**When a migrated device opens standard Claude Desktop instead of using the admin console**

If a device ignores the Enterprise Admin Console and opens standard Claude Desktop, one cause is a leftover key that was emptied rather than deleted, such as a lone empty `bootstrapUrl`. The migration requires removing the old configuration profile or registry policy, even when it carries only bootstrap keys, with keys deleted outright. In the Windows registry the items to delete are values, and administrators should look under both `HKLM\SOFTWARE\Policies\Claude` and `HKCU\SOFTWARE\Policies\Claude`.